**`block.AsAny()` on an MCP connector response**

`AsAny()` lets Go code switch on the concrete type of each block in `response.Content`. For a Claude API response from the beta MCP connector, two cases matter. `anthropic.BetaMCPToolUseBlock` exposes `ServerName`, `Name` and `Input` for a call. `anthropic.BetaMCPToolResultBlock` exposes `IsError`, with the raw result available from `b.JSON.Content.Raw()`.

```go
for _, block := range response.Content {
    switch b := block.AsAny().(type) {
    case anthropic.BetaMCPToolUseBlock:
        fmt.Println("call:", b.ServerName, b.Name, b.Input)
    case anthropic.BetaMCPToolResultBlock:
        fmt.Println("result:", b.IsError, b.JSON.Content.Raw())
    }
}
```